**All OAuth tokens in Claude Desktop on third-party (3P) are encrypted at rest, so signing in to a plugin's server is covered as well, I take it?**

That assumption is wrong for sign-ins to plugin servers. When the sign-in happens outside **Code**, any program that runs under the user's OS account can read the tokens. On Windows and Linux they sit in an unencrypted `.credentials.json` file under `plugin-mcp-auth/` or `connectors/*/plugin-mcp/` in the application-data directory. On macOS they go to the login keychain, or to that file if the keychain rejects the write.

Tokens from a sign-in in **Code** are in Claude Code's own credential store. Encryption with OS secure storage applies to a different group: in-app Google sign-in and MCP servers with `oauth: true` in `managedMcpServers` or an `org-plugins/` plugin.